**How to Bring a Flutter App into a Zoom Video SDK Session**

These instructions follow the order recommended by the Zoom plugin, a partner-built Claude plugin for Zoom integrations in Anthropic's knowledge-work-plugins GitHub repository. They cover the path from app setup to an active session.

**Start with the SDK.** Prepare an `InitConfig`, the configuration used to initialize the SDK, and pass it to the initialization call. Do this before you register any listener or attempt to join.

```text
initSdk(initConfig)
```

**Register the listener and handlers.** With initialization done, register a `ZoomVideoSdkEventListener`. Register your app state handlers at the same stage. Both belong after `initSdk(initConfig)` and before the join in the plugin's recommended flow.

**Join the session.** Call the join method with a join configuration. The join uses a signed token.

```text
joinSession(joinConfig)
```

**Use the helpers.** After joining, work with the session's features through helpers. The plugin names four kinds: audio, video, share and chat.

**Handle events.** The app handles `EventType` callbacks once it is in the session. In the plugin's workflow, the event-handling step covers participant events, session events and quality telemetry.

To check an existing Flutter integration against this recommendation, compare the order of its calls. Initialization with an `InitConfig` should come first, registration of the `ZoomVideoSdkEventListener` and app state handlers second, and the token-based `joinSession(joinConfig)` third. Helper use and `EventType` handling follow the join.